When an MCP (Model Context Protocol) server has to keep state from one call to the next, the sessionless design has the server mint an identifier for that state, and the model passes the identifier along in later calls. No protocol-level session holds the state implicitly, and the `Mcp-Session-Id` header is removed. These server-minted identifiers are called explicit state handles, and the proposal that removed sessions in their favor is SEP-2567, created 2026-03-11 and now at Final status as a historical record.